**Q: Everyone says "North Star metric" and means something different. How does Anthropic's metrics-review skill define it, and what makes a good one?**

The metrics-review skill in Anthropic's Product Management plugin defines the North Star as the single metric that best captures the core value your product delivers to users. It lists four qualities the metric should have. Value-aligned means it moves when users get more value from the product. Leading means it predicts long-term business success, such as revenue and retention. Actionable means the product team can influence it through their work. Understandable means everyone in the company can grasp what it means and why it matters. The North Star sits at the top of the hierarchy that the skill uses to structure a review.